**Q: What uses the AWS SigV4 fixtures in anthropics/sandbox-runtime?**

The test file `test/sandbox/aws-sigv4.test.ts` uses them. Anthropic Sandbox Runtime (srt) enforces filesystem and network restrictions on processes, and its network filtering is proxy-based. That proxy has a re-signer for SigV4, short for AWS Signature Version 4. The test pins the re-signer's behaviour against the vendored `aws-sig-v4-test-suite` fixtures in `test/fixtures/aws-sigv4-suite`, a subset of the official AWS test suite taken from boto/botocore. Each fixture vector supplies a raw HTTP request to sign together with expected results, such as the canonical request, the string to sign and the Authorization header.